**Default idle timeout values for MCP tools in Claude Code**

The idle timeout, the longest Claude Code waits on an MCP tool that sends neither a result nor a progress update, has two default values. Which one applies depends on how Claude Code connects to the MCP server:

- Connected at a URL, over HTTP: five minutes.
- Running on your own computer, over stdio: 30 minutes.

A tool that works silently for 10 minutes stays within the stdio default but passes the HTTP default, where Claude Code ends the call.